**Troubleshooting `ant` CLI setup**

These entries cover problems met while setting up `ant`, the command-line tool for the Claude API.

**The shell cannot find `ant` after `go install`.** Building from source with `go install github.com/anthropics/anthropic-cli/v2/cmd/ant@latest` puts the binary in `$(go env GOPATH)/bin`, a directory that may not be on `PATH`. Add it, then check:

```bash
export PATH="$PATH:$(go env GOPATH)/bin"
ant --version
```

If the build itself does not succeed, check the toolchain, because this method requires Go 1.26.11 or later.

**The host has no browser.** The `ant auth login` command relies on a browser-based OAuth flow against the Claude Console and then stores the credentials locally. The CLI also supports signing in on a browserless host, along with other ways to authenticate: Workload Identity Federation, an API key, and Google Cloud credentials for Claude Models on Google Cloud (Anthropic managed).

**A curl installation is out of date.** Repeat the original install command to update it:

```bash
curl -fsSL https://platform.claude.com/install/ant.sh | sh
```

To get a specific version listed at github.com/anthropics/anthropic-cli/releases instead, end the command with `sh -s 2.24.0`, substituting the version you want.

**Completion in PowerShell disappears in a new session.** Piping the script to `Invoke-Expression` loads it without persisting it. Append it to the profile to keep it, quoting `@completion` and naming the shell `pwsh`:

```powershell
ant '@completion' pwsh >> $PROFILE
```